When an app calling Claude through Google Cloud's Vertex AI sends the same tool definitions with every request, those schemas can be cached by marking one entry: the final tool in the list. The Python below copies that tool from a list named `tools`, so the original stays untouched, and adds the marker.

```python
last_tool = tools[-1].copy()
last_tool["cache_control"] = {"type": "ephemeral"}
```

The modified copy then takes the last position in the list sent to Claude. The marker is prompt caching's `cache_control` field, set to `{"type": "ephemeral"}`.